# Code review: a Python "resume at budget" step for Managed Agents

**Context.** The change handles a Claude Managed Agents session (beta) that was created with a cap of `"50"` (50 cents). It paused at `budget_reached` and reports a `usage.list_cost` of 53 cents. List cost is consumption priced at public list rates. The submitted Python SDK code:

```python
# Attempt A: one cent above the old cap
client.beta.sessions.update(
    session.id,
    budget={
        "type": "limit",
        "max_list_cost": {"amount": "51", "currency": "USD"},
    },
)

# Fallback B: drop the cap for now, add one back later
client.beta.sessions.update(session.id, budget=None)
```

**Comment on A.** The baseline is wrong. Consumption usually runs a fraction past the old `max_list_cost`, and here 51 is below 53, so the call returns a 400 error. Derive the value from `usage.list_cost`. Sending `"53"` is unsafe too: the reported number is rounded and may be under the exact cost used in the check. Go at least a cent above it.

**Comment on B.** The plan in the code comment cannot work. Once a session's budget is removed, no new one can be attached. A session that should stay capped needs a change, not a removal.

**Suggested replacement**, which sets a $5 cap because `amount` is a string of US cents:

```python
updated_session = client.beta.sessions.update(
    session.id,
    budget={
        "type": "limit",
        "max_list_cost": {"amount": "500", "currency": "USD"},
    },
)
print(updated_session.budget.max_list_cost.amount)  # 500
```

**Missing case.** If an interrupt paused a workflow run, including one sent at the cap, this update leaves the run paused and emits no `workflow_run.status_running` for it. After the update, send a `user.message` asking the agent to continue its runs.